Eager to show progress, a new hire at a language-practice app for corporate clients wants to create the safeguarded workspace first and handle the paperwork later. On Claude Platform, that workspace is the fourth step of preparing to offer Enterprise Frontier Safeguards (EFS) to customers, and three others precede it:

1. Accept the EFS terms in the Verification Portal.
2. Check access in the Claude Console.
3. Connect the bucket.
4. Create the workspace that has EFS on.

An Organization Admin works through them in this order, since some settings are irreversible. Steps 3 and 4 are skipped when all customers hold their own key and bucket. This list applies to Claude Platform only. If the app served its clients through Amazon Bedrock, the team would use the separate procedure for offering EFS there.